A bakery chain's reporting assistant compiles monthly sales for several shops in the background. The tool returns bare strings such as "Total: 4,210 items" or "Query timed out", and they arrive in whatever order the jobs finish. Nothing in the text says which shop a line describes.

With async tools on the Claude Messages API, a slow call is answered right away with a running result, and its final result comes later in another message. The tool's output should repeat what identifies the work, and error messages should do so too. Anthropic's tutorial does this for its `run_tests` tool, whose output begins with the package's name. Applied to the bakery in Python:

```python
result = {
    "type": "tool_result",
    "tool_use_id": tool_use_id,
    "content": "Harbour Street shop: Query timed out",
    "status": "failed",
}
```

A successful report takes the same prefix, for example "Harbour Street shop: Total: 4,210 items".